**Briefing: the PandaDoc connector in the Claude Marketplace**

PandaDoc appears in the Claude Marketplace as a connector, meaning a link between Claude and an outside service, with the summary line "Create, send, sign and track documents." Its listing says that a user can create documents, send them out for signature and follow their progress, all directly from a conversation with Claude.

*How it is used.* The listing page carries an "Add to Claude" button. According to the listing, the user connects a PandaDoc account, and from then on can manage the entire document workflow without leaving the conversation.

*What a user can ask for.* The PandaDoc listing offers four sample requests, which together run from drafting to record-keeping:

1. Prepare an NDA (a non-disclosure agreement) from the user's existing templates.
2. Send a proposal to a client.
3. Check which contracts are still waiting to be signed.
4. Pull the complete audit trail for any document.

These four examples line up with the verbs in the listing's description. Preparing an NDA is an act of creation, the proposal request is about sending, and the last two requests, on unsigned contracts and audit trails, are forms of tracking. In each case the user puts the request to Claude inside the conversation.